**Q: I'm new to the Claude API and see a long list of beta types ending in "ErrorDetails". How do I tell which error each one stands for?**

Look at the `error_code` field. In the Claude API's Beta reference, every error details object carries `error_code`, and in each type that field is fixed to one string that identifies the error. Two examples:

```
BetaCMEKNotRuledOutErrorDetails
  error_code: "cmek_not_ruled_out"

BetaStorageInUseErrorDetails
  error_code: "storage_in_use"
```

A `BetaStorageInUseErrorDetails` object always has `"storage_in_use"` as its code, and a `BetaCMEKNotRuledOutErrorDetails` object always has `"cmek_not_ruled_out"`. Reading that string is enough to identify the error that the details object describes.